Between two shifts, a father wants to know which pantry near him is open and whether he can avoid repeating his details at a folding table. The FreshTrak mobile app from Mid-Ohio Food Collective is meant for this. Anthropic's case study of the Food Collective described the app as launching "this fall." In it, a person can find open pantries nearby, create a profile once, reserve a visit at participating pantries, and arrive with check-in already done. Reservations apply only where a pantry participates. FreshTrak began as the system on the pantry side of the desk, recording visits, and the app puts it in the hands of the people the organization calls neighbors. The team used Claude to build the app's neighbor-facing flows and the APIs that feed it data.